**Worked example: tracing the water-bottle request through the orchestrator-workers recipe**

The Claude Cookbook published this Python recipe on December 19, 2024. Its `FlexibleOrchestrator` class, which defaults to `claude-sonnet-5-5`, lets one orchestrator call choose subtasks and gives each to a worker call. `ORCHESTRATOR_PROMPT` and `WORKER_PROMPT` are the two prompt templates. The run starts here:

```python
orchestrator = FlexibleOrchestrator(
    orchestrator_prompt=ORCHESTRATOR_PROMPT,
    worker_prompt=WORKER_PROMPT,
)
results = orchestrator.process(
    task="Write a product description for a new eco-friendly water bottle",
    context={
        "target_audience": "environmentally conscious millennials",
        "key_features": ["plastic-free", "insulated", "lifetime warranty"],
    },
)
```

First, `process()` formats the orchestrator template with the water-bottle sentence and sends it once through `llm_call`, the helper that returns Claude's text:

```python
orchestrator_input = self._format_prompt(self.orchestrator_prompt, task=task, **context)
orchestrator_response = llm_call(orchestrator_input, model=self.model)
```

The template illustrates its XML layout with two sample task types, `formal` and `conversational`. They demonstrate the format only. In the recipe's recorded run, the orchestrator produced three different types: `technical-specifications`, `lifestyle-emotional` and `benefit-practical`.

Next, each of the three becomes a `task_info` dictionary and yields a worker prompt:

```python
worker_input = self._format_prompt(
    self.worker_prompt,
    original_task=task,
    task_type=task_info["type"],
    task_description=task_info["description"],
    **context,
)
worker_response = llm_call(worker_input, model=self.model)
worker_content = extract_xml(worker_response, "response")
```

For the second worker, `original_task` is still the water-bottle sentence, `task_type` is `lifestyle-emotional`, and `task_description` is the orchestrator's instruction to write an inspirational, story-driven description. The helper `extract_xml` then keeps only the text inside the worker's `<response>` tags. The other two workers get the same original task, paired with their own type and description.